**I gave my new credential a completely different display name and the vault still answers 409. What's colliding?**

The collision is on the credential's key, not on its label. In a Claude Managed Agents (beta) vault, each active credential must have a unique key, and which field serves as the key depends on the type:

- MCP credentials: `mcp_server_url`
- Environment-variable credentials: `secret_name`

A 409 means an active credential in that same vault already holds the value you sent. For example, a credential labelled "Notion (new)" conflicts with one labelled "Notion API key for sandbox" if both set `secret_name` to `NOTION_API_KEY`. To resolve it, either update the secret value on the existing credential, or archive that credential, which frees the key, and then create the new one.